Tenants ask a property-management chatbot about the same lengthy building handbook all day, and the app attaches that handbook to every Claude request on Amazon Bedrock's `bedrock-runtime` endpoint. A colleague suggests adding one field at the top of the request body so that the repeated text is handled automatically.

The colleague is describing automatic prompt caching, which is switched on by the top-level `cache_control` field. That field is not supported on `bedrock-runtime`.

Prompt caching itself is supported on this endpoint, in its explicit form. The developer uses explicit cache breakpoints, which means marking the caching points in the prompt deliberately instead of relying on the top-level setting. For the chatbot, the unchanging handbook is the content to cache, and the top-level `cache_control` field stays out of the request.